Before connecting an Azure Key Vault key to Claude through customer-managed encryption keys (CMEK), check what your Azure account is allowed to do. On the vault, it has to create keys and assign RBAC roles. In the Entra tenant, it has to create service principals. That last ability comes from holding Application Administrator, Cloud Application Administrator, or a custom role equivalent to them.